**Can I pull a hidden attestation comment through the Compliance API instead?**

*The Security posture page in claude.ai says our attestation has a comment it no longer shows us. Surely the downloaded report or the API still has it?*

None of those routes will show it. Certain organizations are unable to save attestation comments because of their data-handling settings. If a comment was saved before those settings applied, it remains stored with its attestation, but the page hides it.

The restriction covers everyone in your organization. The comment cannot be read on the page, in the report you download from the page, or through the Compliance API. If a save was refused because of this hidden comment, contact your Anthropic account team.